Someone who wants a refund estimate, a comparison of what filing will cost, or a check of which tax documents they need can find a plugin for those jobs in the Claude marketplace. Its listing describes it this way: "Compare filing costs, estimate your refund, and check what documents you need." The plugin is called TaxAct, it can be added to Claude, and its page is at claude.com/marketplace/plugins/taxact.